**`allowed_callers`: enabling programmatic tool calling on the Claude API**

`allowed_callers` is a field on a tool definition that specifies which contexts can call the tool. It turns on programmatic tool calling, where Claude writes code that calls your tools inside a code execution container. List the `code_execution` tool (version `code_execution_20260120` or later) and add the field to each tool meant for code, using a supported model such as `claude-opus-5-6`. With the Python SDK, the tools list looks like this:

```python
tools=[
    {"type": "code_execution_20260120", "name": "code_execution"},
    {
        "name": "query_database",
        "description": "Execute a SQL query against the sales database. Returns a list of rows as JSON objects.",
        "input_schema": {
            "type": "object",
            "properties": {
                "sql": {"type": "string", "description": "SQL query to execute"}
            },
            "required": ["sql"],
        },
        "allowed_callers": ["code_execution_20260120"],
    },
]
```